Anthropic's failure email for Enterprise Frontier Safeguards (EFS) reports a key that was revoked or disabled, or a bucket that failed its daily check. It usually goes to the platform's organization and not to the platform's customer. If a customer holds the affected key or bucket, the platform passes the news on so the customer can fix the failure in their cloud account. The email shouldn't be the only safeguard: platforms ask customers with their own bucket to check that new objects keep arriving.